# What missing data means in the Compliance API

Something absent from a Claude Compliance API result can have several explanations, and each one calls for a different response.

**No record of access.** Most calls to the Compliance API emit a `compliance_api_accessed` activity in the Activity Feed. Ingesting these into a security information and event management (SIEM) system, together with the other activity types, records who queried compliance data and at what time. Some calls leave no activity at all, successful calls included. A quiet stretch is therefore not proof that the data went unqueried.

**No network or device field.** `actor.ip_address` joins to network, VPN and endpoint logs. `actor.user_agent` joins to endpoint and device inventory and identifies the client app that made the request. Certain actor types, such as `anthropic_actor` and `scim_directory_sync_actor`, carry neither. Inspect `actor.type` before reading them, and use `created_at` to line the event up by time window with any other source.

**No chat or file content.** The API cannot return content that the organization's claude.ai retention policy has already removed, or content that has been deleted. The remedy has to come earlier. Where the eDiscovery horizon is longer than the policy, export chats and files before the window closes. Where content must survive deletion, as under a legal hold, archive chat, file, artifact and remote session content at ingestion.

**No Claude Tag transcript.** Claude Tag session transcripts are cloud sessions that are deleted with their channel or Slack workspace. Removing a channel, deleting it in Slack, or disconnecting a Slack workspace deletes them, and the API cannot return them afterward. An organization that must retain them exports each one to its own archive while ingesting it.